Products that turn up in a team's deals, in customer comparisons and in review site matchups, and that address the same problem for the same users by the same method, are called direct competitors. They form the first of four levels, followed by indirect competitors, adjacent competitors and substitute solutions. This four-level way of identifying the competitive set comes from competitive-brief, a skill in the product-management plugin in anthropics/knowledge-work-plugins.